**Matching a request to a feature in Claude Managed Agents**

Product requests for an agent often sound alike but call for different features. The cases below concern Claude Managed Agents, which is in beta.

*"The agent should follow our invoice reconciliation procedure, and we want to reuse it."* This is a job for skills. A skill packages expertise for a domain-specific workflow in reusable, filesystem-based form, and you attach it to the agent.

*"An operator needs to watch the output and change course halfway."* Use the session event stream. It lets your application send events, stream responses, and interrupt or redirect a session that is still running.

*"Some tool calls should be blocked or held for review."* Use permission policies. They control which calls run across the agent toolset, MCP toolsets and custom tools. The Managed Agents API supports them, in beta, and has them always on, so the choice you make is which policy a tool gets: `auto`, `always_ask` or `always_allow`.

*"Our own backend function should respect those decisions."* A custom tool runs in your application, so the enforcement is in your code. When a call's `evaluated_permission` is `allow`, execute the tool and send back its result. When it is `deny`, leave the tool untouched; the agent gets a tool result reporting the denial. An `ask` value means you approve or deny first.

*"The agent should never have this tool at all."* Disable the tool. A policy only decides when an enabled tool runs.